`canceling` is the state that a Message Batch enters in the Claude Message Batches API once its cancellation has been initiated with `POST /v1/messages/batches/{message_batch_id}/cancel`. While a batch is in this state, the system may complete any requests that are in progress and non-interruptible. The cancellation is finalized after that, so `canceling` marks a cancellation that has started and is not yet final.